Taking a data integration from a new project through to production involves several tasks, and Versori says that its plugin lets Claude handle them. Generated workflows are written in type-safe TypeScript, and local validation runs via Deno. Versori's marketplace listing also names bootstrapping projects, configuring systems and connections, and deploying to production among the things Claude can do. The plugin that provides these skills is called Versori Skills.